**Moving off the deprecated rate limit field in the Ruby SDK**

Ruby code that reads `group_type` from a rate limit depends on a deprecated field. Anthropic's Ruby SDK marked it that way on 2026-09-18 in release 1.72.0, which also introduced `group` with its `display_name`. Code that works with workspace rate limits in particular has two later additions available: ten days afterwards, on 2026-09-28, release 1.74.0 brought `include_inherited` and `source`.